**From a baseline pipeline to reranking**

A developer who wants to see retrieval improve step by step can begin with a basic Retrieval Augmented Generation (RAG) pipeline whose results serve as the baseline. The next step adds context to each chunk before embedding (Contextual Embeddings). After that comes a hybrid search that applies this context to BM25 (Contextual BM25), and reranking is the final addition. This sequence is the one followed by Anthropic's Claude Cookbook guide on contextual retrieval, dated September 13, 2024.